Picture a laundry service's route planner, operated by Claude through a desktop. One response asks for a click on the address field, some typing, then a key press, and the click fails. Typing anyway would put the address in the wrong place.

The computer use toolset `computer_toolset_20260801` often returns several `tool_use` blocks in one turn, called a batch action. The application iterates over all of them instead of reading only the first. It runs them sequentially, in order, and stops at the first failure. The blocks that never ran still get an answer, with this exact text:

```
Not executed: an earlier computer action in this turn failed.
```

In the planner's case, the typing and the key press both receive it. A developer whose loop can't run batches yet can use the tool parameters to limit Claude to one action per turn.